Priya maintains a small booking application for a chain of yoga studios. She has no security specialist to call, and she wants help spotting weaknesses in the application and repairing them while she works with Claude.

Browsing the Claude marketplace, she finds a plugin called Snyk Security. Its listing says it lets users "find and fix security issues in your applications leveraging Snyk platform capabilities." That matches both halves of her problem: locating the issues and fixing them. The checking draws on Snyk's own platform, which the plugin makes available in her AI-assisted work.

To get it, she opens the Snyk Security page in the marketplace at claude.com/marketplace/plugins/snyk-security and selects "Add to Claude". The same page shows the scanning types that the plugin supports and the names of its tools.